Something keeps reformatting files in Yusuf's game project, and he suspects a Claude Code plugin named `formatter` from his company's `your-org` marketplace. He wants to switch it off to test the theory, switch it back on to confirm, and then remove it from the project, all from his terminal.

Claude Code's shell commands handle this without starting a session. The plugin is written as its name, `@`, and its marketplace:

```bash
claude plugin disable formatter@your-org
claude plugin enable formatter@your-org
claude plugin uninstall formatter@your-org --scope project
```

The first two commands have no `--scope`, so `disable` and `enable` act on the most specific scope whose settings already list the plugin. The third needs `--scope project`, because `uninstall` acts on user scope when the flag is omitted, and Yusuf wants the plugin uninstalled at project scope.